A head of M&A has ten minutes before a call with her own boss, who will not ask about individual transactions. He wants the overall picture: how much is live, what is in trouble, what is coming in and what will finish soon.

Those questions match the pipeline summary that the deal-tracker skill has Claude include in its weekly deal review. The skill is part of the investment-banking plugin in Anthropic's anthropics/financial-services repository, and its summary covers four points:

- total active deals by stage
- deals at risk, meaning missed milestones or stalled processes
- new mandates or pitches in the pipeline
- expected closings this quarter

The closings line is limited to the current quarter. The summary comes in addition to the updates written for each active deal, so she can take these four points to the call.